An operations tool builds detailed incident postmortems from large log bundles. The first call fits the budget, but after several continuations the cost per call jumps by more than the added text seemed to justify.

The tool continues paused turns with Resumable Messages, in beta on Claude Platform. Earlier output that the model sees is billed as input on a resuming request, so the prompt grows as the turn goes on. Two effects can follow:

- On some models, the earlier output can trigger long context pricing.
- With prompt caching, the earlier output can leave the last cache write outside the lookback window, which causes another cache write.

To find the cause, check whether the chosen model has long context pricing, and review `usage` on each resuming request for the point where the prompt crossed into it or a new cache write appeared.